A vintage synthesizer forum wants a Claude-based helper that answers from its archive: thousands of `.txt` repair notes, plus discussion threads the developer has already split into individual posts. To hand these over as documents in December 2024, he was printing each text file to PDF first, which added a slow and pointless build step.

On January 23, 2025, the Messages API added support for two more document kinds: plain text documents and custom content documents. The repair notes are already plain text, so they can be sent as plain text documents with no conversion. Custom content documents are the other option to consider for the threads he structured himself. Citations, which let Claude provide source attribution for information, launched in the Claude API on the same day.